An API key or access token used with the Claude API resolves to a workspace, and the request counts against that workspace. A team running services under several workspaces can confirm which one a given call used by looking at the response itself: the workspace's ID is returned in the `anthropic-workspace-id` response header.